A municipal water utility wants an agent to spot leaks by cross-checking four exports: meter readings as CSV, pipe records as XML, work orders as JSON and alert thresholds as YAML. The developer has scheduled a week to write converters that turn everything into one format.

All four are data formats that a Claude Managed Agents (beta) agent can work with as mounted files, so the converters can be dropped. Each export is uploaded through the Files API and given an entry in the session's `resources` array. In Python:

```python
resources = [
    {"type": "file", "file_id": "file_abc123", "mount_path": "/meters.csv"},
    {"type": "file", "file_id": "file_def456", "mount_path": "/pipes.xml"},
    {"type": "file", "file_id": "file_ghi789", "mount_path": "/orders.json"},
    {"type": "file", "file_id": "file_jkl012", "mount_path": "/thresholds.yaml"},
]
```

The agent reads them as read-only copies under `/mnt/session/uploads/`, for example at `/mnt/session/uploads/pipes.xml`.